**A user deleted a chat that is under legal hold**

*Suppose we have a legal hold and an employee deletes a conversation. I assumed the Claude Compliance API works like an admin backdoor that can still fetch the content. Does it?*

It doesn't. Content that has already been deleted cannot be returned through the Compliance API, whether it is chat content or a remote session transcript (a session that ran in the cloud).

When such material must survive deletion, build the copy into ingestion. Export these to your own archive as your pipeline reads them:

- chat content
- file content
- artifact content
- remote session content

The archived copy is what you will have if a deletion happens later. Waiting until the deletion is noticed leaves nothing to retrieve from the API.